Leave every pinning variable unset in Claude Code on Amazon Bedrock, and a session in a `us-*` region on the Invoke API runs its primary model under an ID such as `us.anthropic.claude-opus-5-6`. Depending on region, Invoke API users may be held on an older version instead. Check the data retention requirements ahead of any deployment, because they apply to this default primary model, which is Claude Opus 5.6.